**What does a successful Bundle detach return?**

*Writing a test for our Claude Tag integration and want to assert on the response.*

The Claude Tag API (beta, Claude Enterprise organizations only) confirms the deletion of the Bundle target, meaning the attachment of a Bundle to a Slack channel or workspace, with this body:

```json
{
  "type": "bundle_target_deleted",
  "bundle_target_id": "btgt_011CZkZpBv9yQd6wKhAr8MnU1CZkZwPd5fSj8tMxUr3ZcH",
  "id": "btgt_011CZkZpBv9yQd6wKhAr8MnU1CZkZwPd5fSj8tMxUr3ZcH"
}
```

Assert that `type` equals `bundle_target_deleted`. The deleted target's `btgt_` ID shows up twice, in `bundle_target_id` and in `id`, so `id` here isn't the Bundle's `capp_` ID. In Python, if you store the result of `client.beta.organization.claude_tag.bundles.targets.delete(...)` as `deleted_target`, read it as `deleted_target.bundle_target_id`.